STS web identity tokens and EKS projected service-account tokens are the two AWS options in Workload Identity Federation, which lets a workload exchange a platform-issued JWT for a short-lived Claude API token. Microsoft Entra ID likewise has two: Managed Identity through the Azure Instance Metadata Service (IMDS), and Entra Workload ID on AKS. Kubernetes clusters that are self-managed or on-premise use projected service-account tokens.